On some Claude models, passing a non-tool result to a request with thinking strips every previously cached thinking block from context, and the messages that follow those blocks leave the prompt cache. Cached tools and system content are untouched. The loss doesn't occur on Claude Haiku 5.5, any Claude Mythos or Claude Fable model, Sonnet models from Claude Sonnet 4.6 onward, or Opus models from Claude Opus 4.5 onward, where thinking blocks are preserved by default.